On a 16:9 slide taken as 13.33" wide, a 12.5" table starts about 0.42" from the left and a 12" table at `x = 0.67`. Both come from `x = (slideWidth - tableWidth) / 2`:

```javascript
const SLIDE_W = 13.33; // 16:9 slide width
const TABLE_W = 12.5;  // total table width (sum of all column widths)
const TABLE_X = (SLIDE_W - TABLE_W) / 2; // ≈ 0.42"
```

`TABLE_X` becomes the `x` option of pptxgenjs's `slide.addTable`, and any adjustment to the `colW` widths means recalculating it as `(SLIDE_W - sum(colW)) / 2`. This is the centering rule Claude follows for the deals table in S&P Global's funding-digest skill, which forbids left-aligning that table to the slide edge.